**`disableClaudeAiConnectors` and precedence in Claude Code**

`disableClaudeAiConnectors` is one of a few security keys for which Claude Code honors the restrictive value from any settings file, instead of simply using the highest level. If a project's settings contain the following, the restriction stays on even when another level sets the key differently:

```json
{
  "disableClaudeAiConnectors": true
}
```

This is an exception to the normal order of managed, command line, project local, shared project, and user settings.